A server developer at a fitness startup is asked by the Mac team what her service must have ready before their video class feature can start. She wants to know where her work sits in the app's startup order.

According to the Zoom plugin, a partner-built Claude plugin in Anthropic's knowledge-work-plugins repository, her part comes first. The plugin's macOS Lifecycle Workflow for the Zoom Video SDK opens its operational sequence with this step: "Request token from backend." Initializing the SDK is step two, so the app asks the backend for the token before the SDK is initialized. The workflow's flowchart shows the same order:

```mermaid
flowchart TD
  A[Fetch token] --> B[Initialize SDK]
```

Joining the session, starting media and handling updates all come later in the sequence, after the token request.